The new organization is missing. A developer at an aquarium group picked a fresh one during setup, intending it for an exhibit-script assistant, and then left the final screen without signing anything. Now he can't find it and suspects a delay.

The cause is the exit that he took. During Enterprise Frontier Safeguards (EFS) setup on Claude Platform, picking a new organization doesn't bring it into existence right away. The Verification Portal, Anthropic's site for applying to programs, usually creates it as the company accepts the terms. Clicking **Finish without terms** or **Cancel** creates no organization, though both buttons keep the use that was marked.

The group can still accept the terms later. That step deserves some thought, since EFS is in beta and a company can't undo acceptance by itself, so it should first learn what getting access changes for its linked organizations.